# Worked example: grading an ATAC-seq library after nf-core/atacseq

Anthropic's bio-research plugin includes a reference for nf-core/atacseq 2.1.2 that rates five quality metrics as good, acceptable or poor. This example applies those ratings to a hypothetical library with 85% mapped reads, 25% mitochondrial reads, 55% duplicates, a FRiP of 20% and a TSS enrichment of 7.

**Mapped reads, 85%.** More than 80% is good, 60-80% is acceptable and less than 60% is poor. The library rates good.

**Mitochondrial reads, 25%.** For this metric lower is better: under 20% is good, 20-40% is acceptable and over 40% is poor. The library rates acceptable.

**Duplicates, 55%.** Under 30% is good, 30-50% is acceptable and over 50% is poor. The library rates poor.

**FRiP, 20%.** FRiP is the fraction of reads in peaks. Above 30% is good, 15-30% is acceptable and below 15% is poor. The library rates acceptable.

**TSS enrichment, 7.** TSS stands for transcription start site. A value above 6 is good, 4-6 is acceptable and below 4 is poor. The library rates good.

The final check in the plugin's reference has no three-level rating. Fragment sizes should show nucleosomal periodicity, at about 50 bp for nucleosome-free fragments and about 200 bp for mono-nucleosome fragments.

Three folders in the results are relevant to this kind of review. TSS enrichment is shown in `deeptools/plotProfile/`, library complexity is shown in `deeptools/plotFingerprint/`, and the run also writes a `multiqc/` folder.